The `draw()` function in the concept-map template of the Playground plugin's playground skill renders the map in three steps. It clears the canvas with `ctx.clearRect(0, 0, W, H)`, draws every edge, and then draws every node. Because edges come first, they lie under the nodes.

```javascript
function draw() {
  ctx.clearRect(0, 0, W, H);
  edges.forEach(e => drawEdge(e));  // edges first, under nodes
  nodes.forEach(n => drawNode(n));  // nodes on top
}
```